The sole privacy counsel at a small company has no example assessment saved in her setup and wonders what shape a first draft will take. When no seed structure was captured, the pia-generation skill in Anthropic's privacy-legal plugin falls back to its default Privacy Impact Assessment (PIA) template. It opens with an executive summary and then runs through seven numbered sections:

1. Description of processing
2. Lawful basis
3. Data flow
4. Privacy policy consistency
5. Risks and mitigations
6. Data subject rights
7. Recommendation

She can start a draft with a command like this one:

```
/privacy-legal:pia-generation "Location sharing feature"
```

Like every output of the plugin, the result is a draft for attorney review, and a human signs the PIA. If the team's config CLAUDE.md later holds a seed structure, the skill uses that instead.